Memory for Claude Managed Agents carries an agent's learning across sessions. According to Anthropic's changelog entry of April 23, 2026, which announced the feature in public beta, agents built on Claude Managed Agents can keep what they learn in one session and use it in the next "instead of starting from zero each time." The entry illustrates this with a Managed Agents session in the Console where the agent reads a team note from memory.